**Memory stores carry preferences into new Claude Managed Agents sessions**

A memory store in Claude Managed Agents (public beta) is a directory of files that outlives any one session. When a brand new session lists the same store in `resources`, the agent can read what earlier sessions wrote. In the Claude Cookbook shopping-assistant example published April 24, 2026, whose default model was `claude-sonnet-4-6`, the agent read `/mnt/memory/shopper-preferences/` before replying. It then suggested vegan-leather, earth-tone work bags under $200, although the returning customer's message named none of those preferences. In the Anthropic Python SDK:

```python
session_two = client.beta.sessions.create(
    agent={"type": "agent", "id": agent.id, "version": agent.version},
    environment_id=environment.id,
    resources=[memory_resource],  # same store, new session
)
```

Here `memory_resource` is the `memory_store` entry that the first session also used.